A pod that is terminating, or that predates its Sandbox's last resume, does not qualify to have a CMA session's work item recorded for it. The qualifying pod also has to be controlled by the Sandbox and carry either the Sandbox's name or the name in its `agents.x-k8s.io/pod-name` annotation. Once that pod is Running, and once the Sandbox is Ready where a SandboxClaim is used (the claim path), the work item is recorded under the pod UID. These checks are made by `cma-dispatcher` from anthropics/anthropic-cli.